The owner of a recipe site has a model rate generated cooking instructions and plans to choose between two writing models on those ratings. He has never checked whether a person would rate them the same way, and asks how much checking is enough.

In the "Picking the Right Model" workshop from Anthropic's cwc-workshops repository, the eval-audit-and-sweep skill's audit checklist asks whether an LLM judge (a model serving as grader) has been calibrated against human labels. That means validating it on a sample that humans labelled independently and noting the agreement rate. A few dozen examples is usually enough. If judge-human agreement on clear-cut cases is well below about 90%, the judge prompt usually needs another iteration before its scores can be trusted for model comparisons. He should have people label the sample, compare verdicts, and revise the prompt if agreement falls well short.